One failed request in a Message Batch leaves the other requests unaffected, since each is processed on its own with no data leaking across them. To learn how a particular request fared, a developer retrieves the batch results and looks for `succeeded`, `errored`, `canceled`, or `expired`, with extra error details supplied in the `errored` case. The Message Batches API gives that outcome in the request's `result` field.